**Linked billing eligibility: prepaid credits or invoiced billing**

Linked billing can charge a customer only when that customer's Claude organization pays Anthropic directly for its API usage. Two payment arrangements qualify: prepaid credits and invoiced billing. A Claude subscription alone doesn't qualify. An organization that holds only a subscription, with no Claude API access of its own, can't even link your app. Linked billing is a beta feature of Claude Platform OAuth that lets customers cover the Claude usage in your product.